**Design note: why the headline metric and the goal are separate settings**

An eval hill-climb (`/claude-api hillclimb`) iterates on a Claude-powered app against a fixed eval and keeps loop state and report configuration in `_state.json`. Two of its settings answer different questions: which number the report leads with, and which round counts as best.

```json
{ "goal": {"target": "quality", "direction": "higher", "hold": ["cost_usd"]},
  "best": {"round": 0, "test_score": 0.70},
  "train_ids": ["case_01"], "test_ids": ["case_02"],
  "metrics": [
    {"id": "quality", "kind": "judge"},
    {"id": "pass",    "kind": "binary", "label": "Pass"}
  ] }
```

**The headline follows a rule about the list.** With several metrics, the report leads with the first one whose kind is `binary`, and falls back to `metrics[0]` when none is binary. In the file above the headline is `pass`, even though `quality` is listed first. Order decides among several binary metrics, and it decides when there are none.

**The goal follows the user's intent.** `goal` names the metric or perf field being optimized, its direction and the metrics that must hold. Here the team wants higher `quality` while holding `cost_usd`. Recording this lets `best` be chosen against the goal and not blindly against the headline.

**Most fields can be left out.** Only the split ids, `train_ids` and `test_ids`, are required. `metrics` and `perf_fields` exist to override what the report would infer from the data. `best.round` counts from 0, so the value 0 above means the baseline is still the best round.

**Per-case movement is derived.** The report builder, full or lite, produces `trajectory/scores.tsv`, which gives each case's mean on the primary metric with one column per round.